Marisol writes a weekly newsletter on cryptocurrency markets. She wants today's numbers and the past record in the same conversation with Claude, instead of copying figures from several browser tabs.

The entry she needs is listed in the Claude marketplace under the name "CoinDesk", with the tagline "Access Live & Historical Crypto Data, Indices". Its full name is the CoinDesk Data & Indices Connector. It fits her need because it provides both real-time and historical digital asset market data. Its listing says that this data is "powered by institutional-grade infrastructure", which is the listing's own description of the service.

To get it, Marisol opens claude.com/marketplace/plugins/coindesk and selects Add to Claude, which opens in a new tab.